Local checks look fine on the system that lets Claude read a theater company's scheduling tools. What the developer can't tell from the terminal is whether the issuer in use is the same one that the admin sees in the browser.

A fingerprint comparison settles it. When a Claude Enterprise MCP tunnel install switches to a certificate authority (CA) that setup added, print the install's CA fingerprint and give it to an Owner (Owner or Primary Owner). The Owner opens the tunnel from **Organization settings > Tunnels** in claude.ai and compares it with the added CA under **Certificates**.

A mismatch means revoking nothing and replacing the CA that setup created. A match leads to a tool call test, once no old pod is left (Helm) or each added host has the new server certificate (Docker Compose). Research preview tunnels qualify on release 3.0.0 or later.